# Workspaces in a Claude Console organization

A workspace is a partition inside one Claude Console organization. API keys, spend limits, rate limits and usage reporting are divided along workspace lines. Most organizations create one workspace per team or one per environment.

The Admin API manages workspaces through REST endpoints under `/v1/organizations`. The Anthropic Python SDK exposes them as `client.beta.organization` from version 1.1.0. The Admin API isn't available for individual accounts, and an API key scoped to a single workspace can't call it.

## Tags

A new workspace can carry `tags`, which hold metadata of your own choosing. A cost center is a typical use. Every read of the workspace returns them.

```python
import anthropic

client = anthropic.Anthropic(profile="admin")  # stored org:admin OAuth login
TEAM = "research-20260826-180659"

workspace = client.beta.organization.workspaces.create(
    name=TEAM,
    tags={"team": "research", "cost-center": "4711"},
)
```

Later edits go through `workspaces.update()`, which can change the name, the display color or the tags. The tags that you send are merged into the existing set, and a value of `None` deletes that tag:

```python
workspace = client.beta.organization.workspaces.update(
    workspace.id, tags={"env": "sandbox", "cost-center": None}
)
print(workspace.tags)
# {'env': 'sandbox', 'team': 'research'}
```

The `team` tag survived because the update never mentioned it.

## Membership

A workspace has implicit and explicit members. Organization admins and billing users belong to every workspace implicitly, and `client.beta.organization.workspaces.members.list()` leaves them out. All other people need an explicit workspace role, for example `workspace_user`, `workspace_developer` or `workspace_admin`. An empty member list on a fresh workspace therefore doesn't mean that nobody belongs to it.